On Google Cloud (Anthropic managed), Claude's Delete a Telemetry Destination endpoint is reached through `claude.googleapis.com`, under a path that includes the Google Cloud project. Authentication uses a Bearer access token printed by `gcloud auth application-default print-access-token`. The destination named by `$DESTINATION_ID` is deleted for good and can't be restored.

```bash
curl https://claude.googleapis.com/v1/projects/$ANTHROPIC_GOOGLE_CLOUD_PROJECT/locations/global/claudeOrganization/invoke/v1/organizations/telemetry_destinations/$DESTINATION_ID \
    -X DELETE \
    -H 'anthropic-version: 2026-10-21' \
    -H "Authorization: Bearer $(gcloud auth application-default print-access-token)"
```